**Q: Freshly scaffolded commerce agent, still on the reference session store. One worker only for now, yes?**

Yes. In `anthropics/commerce-agents`, the reference `SessionStore`, the mock backends' carts and `ChangeLedger` all live in one process's memory. The commerce-builder plugin's `/scaffold-commerce-agent` command therefore says to run one worker until the app's real session store, the real cart service and a change store replace them. The danger is that a second worker silently splits sessions and carts between processes, so nothing flags the problem when it happens. The session store is swapped in through a `SessionStore` subclass that overrides its six storage methods.